**Q: We're upgrading our classifier to Claude 5 and want to compare Opus, Sonnet and Haiku. Will the schema-following responses we rely on be available on all three?**

Yes, each family has at least one Claude 5-generation model that supports structured outputs, the Claude Platform feature in which the response follows a JSON schema sent with the request. For Opus, the choices are `claude-opus-5`, `claude-opus-5-5` and `claude-opus-5-6`. Sonnet has three matching versions: `claude-sonnet-5`, `claude-sonnet-5-5` and `claude-sonnet-5-6`. Haiku has one in this generation, `claude-haiku-5-5`. In the Python SDK, you can run your comparison by giving `client.messages.parse()` each of these IDs as `model` while passing your Pydantic schema class as `output_format`.